# How to add the computer use toolset to a catalog that already uses tool search

Suppose an agent on the Claude API already relies on tool search, where Claude (4.5 and later models) discovers tools on demand, and you now want to add computer use. The computer use toolset, `computer_toolset_20260801`, is one entry in `tools` that holds several member tools, and it follows different deferral rules from a plain tool. The browser use toolset, `browser_toolset_20260801`, follows the same rules described here.

**Step 1: leave the search entry alone.** It keeps its dated `type` and undated `name`:

```json
{
  "type": "tool_search_tool_bm25_20251119",
  "name": "tool_search_tool_bm25"
}
```

The regex equivalent pairs `tool_search_tool_regex_20251119` with `tool_search_tool_regex`. Neither entry should ever carry `defer_loading: true`.

**Step 2: decide once for the whole toolset.** A toolset defers and expands as a unit, so you cannot load some enabled members up front and hold back others. When Claude discovers a deferred toolset through search, all of its enabled members arrive in context together.

**Step 3: put the setting in the right place.** Set `defer_loading` for each member tool inside the entry's `configs` object. Copying the habit from plain tools and writing it on the toolset entry itself causes the API to reject the request.

**Step 4: check for agreement.** Confirm that `defer_loading` resolves to the same value on every enabled member.

**Step 5: revisit what loads up front.** Anything without `defer_loading` enters context immediately. Reserve that treatment for the 3–5 tools your agent uses most often, since Claude can call those directly with no search in between.